Some error types in Model Context Protocol (MCP) schema version 2026-07-28 define the whole response envelope and not only the inner error object. They carry `jsonrpc: "2.0"`, an `id` of type `RequestId` that may be absent, and an `error` field in which the code is fixed and structured `data` is mandatory:

```ts
interface MissingRequiredClientCapabilityError {
  jsonrpc: "2.0";
  id?: RequestId;
  error: Error & {
    code: -32021;
    data: { requiredCapabilities: ClientCapabilities };
  };
}
```

The envelope is inherited from `JSONRPCErrorResponse`. `UnsupportedProtocolVersionError` (-32022) follows this pattern alongside `MissingRequiredClientCapabilityError`.